**Worked Example: Repairing a Scaffold Prompt**

Suppose a draft worksheet from Anthropic's `k12-lesson-differentiation` skill, which adapts a lesson into tiered versions, contains this line:

> **Before Task 2 — sensemaking check:** Complete this sentence…

The skill's output contract rejects it on two grounds, and the repair then touches the teacher plan as well.

*First, the vocabulary.* "Sensemaking check" is instructional-design terminology, which student pages never use. On a worksheet such teacher words come across as labels about the student. The same ban covers "formative check," "misconception," "scaffold," "tier," "differentiation" and "anchor task." The student-language replacement here is "Check your thinking." Had the draft said "Write a CER," the fix would be "Explain your claim with evidence and reasoning."

*Second, the shape.* A long bold inline label is never allowed. A scaffold prompt gets a short, student-friendly subheading on a line of its own, naming what the student does and not the pedagogy behind it. The prompt follows as a normal paragraph:

> *Check your thinking*
>
> Complete this sentence…

*Third, the length.* The finished prompt is subject to the density rules, which exist because teachers consistently flag walls of text. It may run to 3 sentences at most. If it is turned into bullets instead, each must be a one-idea fragment of about 15 words or fewer, with no clauses chained by semicolons.

*Last, the plan.* Check O6, artifact alignment, requires each task printed on a tier document to appear in that tier's Worksheet tasks line in the teacher plan, with its scaffold named. The contract's model entry is "P1 (tape diagram + sentence support)" rather than a bare "P1". Leaving a printed task out of the plan fails the check, and naming a scaffold that the worksheet does not print fails it too.